Finding out-of-date plant documents is the reason Claude mentions a conflict between a file and a user's answer during setup. It mentions the conflict a single time, naming the file, and records what the user said. If there are no documents at all, the document drop in Step 2 is skipped and each later step is asked of the user directly. Both behaviours are instructions in the `onboarding` skill of Anthropic's Claude for Manufacturing plugin.